**Q: I keep getting asked which of our jobs made which Claude API calls. Would service accounts make that easier to answer than the workspace API key everyone shares?**

They help, because the two are different kinds of thing. A workspace API key *is* a credential. An Anthropic service account (`svac_...`) is a named, non-human identity in your organization that *has* credentials: a service account key, or a short-lived federated token from Workload Identity Federation.

Since each workload authenticates as a named service account, you can more easily audit which workloads acted as which service account. For example, a nightly report job and a deploy pipeline can each authenticate as their own service account, whichever credential type they use to do it.